**I have my heat map data as rows of characters and colors. How do I turn that into the string a Claude Code mod's `Raster` wants?**

Flatten the rows into three numbers per cell (code point, color, background), store them as 32-bit integers, and base64-encode the bytes. This JavaScript helper takes rows of `[character, color]` pairs and uses the terminal's default as every background:

```javascript
const DEFAULT_COLOR = 0x01000000

function cellsOf(rows) {
  const numbers = rows.flat().flatMap(([char, color]) => [char.codePointAt(0), color, DEFAULT_COLOR])
  return new Uint8Array(Uint32Array.from(numbers).buffer).toBase64()
}

const rows = [
  [['█', 0x2e7d32], ['█', 0xf9a825], ['█', 0xc62828]],
  [['█', 0x2e7d32], ['█', 0x2e7d32], ['█', 0xf9a825]],
]
```

Inside your `ui.render` hook, get `Raster` from `$.ui.resolve(e)` and draw it:

```javascript
Raster({ key: 'grid', columns: 3, rows: 2, cells: cellsOf(rows) })
```

Only the terminal has `Raster`, and each character must be one cell wide.